**Q: I have two ideas: a tweak to how MCP sessions work on the wire, and a generic proxy framework. Since interceptors sit in the message path, should I bring both to the Interceptors WG?**

Neither one fits there. Changes to the transport-layer wire format or the session model are out of scope for the MCP Interceptors Working Group because the Transports WG owns them, so your first idea belongs with that group. General-purpose middleware or proxy infrastructure is also excluded when it goes beyond what the Model Context Protocol (MCP) requires. The Interceptors WG concentrates on the proposed interceptor primitive (validators and mutators for context operations) and its reference implementations, which do include a common interceptor sidecar/proxy runtime.